# The Ontora connector's tools, compared by purpose

Ontora has a connector in the Claude marketplace (claude.com/marketplace/plugins/ontora). By its listing's account, Ontora collects knowledge from a company's employees through AI-led conversations, and this helps the company see how work gets done, find bottlenecks and improve its processes. The tools that the listing names can be sorted into three groups.

| Purpose | Tools |
|---|---|
| Campaigns and participants | `create_campaign`, `get_campaign`, `list_campaigns`, `pause_campaign`, `resume_campaign`, `add_contacts`, `find_participants`, `get_progress`, `get_campaign_coverage`, `get_interview_guide`, `list_campaign_conversations` |
| Results, reports and transcripts | `query_campaign`, `aggregate_facts`, `get_question_results`, `get_report_outline`, `get_report_section`, `get_transcript_page`, `export_report_markdown`, `export_transcript_markdown` |
| Organization and account information | `get_organization_entity`, `resolve_organization_names`, `get_profile`, `get_my_permissions`, `list_connected_workspaces` |

The first group, with eleven tools, is the largest. It concerns interview campaigns, which is Ontora's term for groups of interviews around a shared topic, and the people who take part in them. It holds the paired tools `pause_campaign` and `resume_campaign`.

Eight tools make up the second group. Reports appear in three of the names (`get_report_outline`, `get_report_section` and `export_report_markdown`), and transcripts appear in two (`get_transcript_page` and `export_transcript_markdown`). The other three are `query_campaign`, `aggregate_facts` and `get_question_results`.

The third group has five tools. Two carry the word organization in their names: `get_organization_entity` and `resolve_organization_names`. The remaining three, `get_profile`, `get_my_permissions` and `list_connected_workspaces`, concern account information.